**Getting an agent's reply to one user message**

One conversational turn with a Claude Managed Agents (beta) session runs on events: your message goes in as an event, and the answer comes back as events until the session idles. To assemble the full reply in Python, join the text blocks from `agent.message` events. The message is sent with `client.beta.sessions.events.send` from within an open `client.beta.sessions.events.stream` block.

```python
reply_parts = []
with client.beta.sessions.events.stream(session_id) as stream:
    client.beta.sessions.events.send(
        session_id,
        events=[{"type": "user.message",
                 "content": [{"type": "text", "text": "Suggest a jacket."}]}],
    )
    for event in stream:
        if event.type == "agent.message":
            reply_parts += [b.text for b in event.content if b.type == "text"]
        elif event.type == "session.status_idle":
            break
        elif event.type == "session.status_terminated":
            break
reply = "".join(reply_parts)
```